Jonas built two skills for summarizing meeting notes. He suspects the judge preferred one of them for its tidy layout, not for its accuracy, and he wants any explanation to begin with what the judge actually cared about.

That is where the Post-hoc Analyzer agent in the skill-creator plugin begins. Step 1 of its process is to read the blind comparator's output, a JSON file found at `comparison_result_path`. The blind comparator is the judge that chose between outputs A and B. From that file the analyzer notes the winning side, the reasoning, and any scores. It then works out what the comparator valued in the winning output. Reading the skills and the execution transcripts comes in later steps, after this one.